**Deciding Whether to Hand a Task to Autosheet**

Autosheet is a plugin through which Claude runs a spreadsheet agent in Google Sheets. Four questions help determine whether a task suits it.

**Can you edit the spreadsheet?** Autosheet works with any spreadsheet that the user is able to edit. Access is arranged with OAuth, the authorization method by which users grant Autosheet access to their own Google Sheets.

**Does the task match what it does day to day?** Formula work is covered, whether you need a formula written, a broken one fixed or an unfamiliar one explained. So is building output such as a chart, a pivot table, an analysis, a report or a dashboard. Formatting and styling apply at the level of cells, ranges or whole sheets.

**Is the job too small to delegate?** According to the Autosheet listing, probably not. It recommends delegating most work involving a Google Sheet, and it specifically includes simply reading data or inspecting structure. The listing supports this by claiming that Autosheet is reliable, fast and token-efficient, and that it helps keep context clean. Context here means the material that Claude holds during a conversation.

**Does your field matter?** The listing ties use to the spreadsheet rather than to a profession. It says that teams use Autosheet "wherever work lives in a spreadsheet", and it names accounting, finance, HR, inventory and education as examples in a list that ends with "and more".